**Change workspace: the check before and the pause after**

**Change workspace**, on a Linked billing app's **Client authentication** tab in the Claude Console, selects a new default workspace, the place where requests with customers' own access tokens run. Before clicking it, confirm that the operator service account, which bills customers, is a member of the new workspace. Select the workspace and click **Save**. Then hold off on refreshing tokens for a few minutes: until the change reaches `auth.claude.com`, a refresh can return tokens that still run in the earlier workspace. Linked billing is in beta.